**Q: Zoom only uploads recordings to my bucket, so granting `s3:PutObject` should be enough, shouldn't it?**

No. For Cross Account Access, the IAM-role authentication method of Zoom Video SDK BYOS (Bring Your Own Storage), the policy allows five actions across two resources:

```json
{
  "Version": "2012-10-17",
  "Statement": [
    {
      "Sid": "S3BucketList",
      "Effect": "Allow",
      "Action": [
        "s3:ListBucket",
        "s3:GetBucketLocation"
      ],
      "Resource": "arn:aws:s3:::your_bucket_name"
    },
    {
      "Sid": "S3ObjectAccess",
      "Effect": "Allow",
      "Action": [
        "s3:GetObject",
        "s3:PutObject",
        "s3:DeleteObject"
      ],
      "Resource": "arn:aws:s3:::your_bucket_name/*"
    }
  ]
}
```

The bucket itself gets `s3:ListBucket` and `s3:GetBucketLocation`. The objects inside it, matched by the trailing `/*`, get `s3:GetObject`, `s3:PutObject` and `s3:DeleteObject`. The BYOS guide in the Zoom plugin for Claude traces "Permission denied" errors to missing S3 permissions and says to check that the IAM policy has all required actions.